The `file` argument and the `params._meta` object are the two file-related parts of the curl test for a Claude connector upload's first call, under the experimental `io.modelcontextprotocol/files` MCP extension. `file` has `id`, `name`, `mimeType` and `size`, where `size` matches a file the developer actually has; `digest` is added if the tool's schema requires it. `_meta` states the protocol version, the client's info, and the client's capabilities.

```json
"params": {
  "name": "save_to_folder",
  "arguments": {"folderId": "fld_8c1a", "file": {
    "id": "file-1", "name": "Q3 report.pdf",
    "mimeType": "application/pdf", "size": 41204133}},
  "_meta": {
    "io.modelcontextprotocol/protocolVersion": "2026-07-28",
    "io.modelcontextprotocol/clientInfo": {"name": "test", "version": "1"},
    "io.modelcontextprotocol/clientCapabilities": {"extensions": {
      "io.modelcontextprotocol/files": {"upload": {}, "download": {}}}}}}
```